**Interleaved thinking is about position, not chaining**

Interleaved thinking, in Claude Platform's thinking with tool use, alters where thinking blocks appear. It isn't a prerequisite for multi-step work, because Claude can chain tool calls whether or not it is in effect. Its coverage includes both client tools and server tools. When server tools are involved, a single response can contain several calls with thinking blocks placed between them.